If a Claude feature or service is unavailable in an account provided by a university, the institution may have decided to restrict it. Universities are allowed to limit functionality for their users, because under Claude for Education the organization is the party that decides which services and features its accounts can reach.